Verifying that prompt caching works means looking at the response from the Claude API, not at the request. A developer who has just added a `cacheControl` marker to a long system prompt can run the call and inspect two values on the message that comes back. With the Anthropic PHP SDK both live under `usage` and have camelCase names, `cacheCreationInputTokens` and `cacheReadInputTokens`.

```php
$usage = $message->usage;
var_dump($usage->cacheCreationInputTokens, $usage->cacheReadInputTokens);
```